**Picking a context editing edit for a stale tool payload**

Suppose an agent on the Claude API called a tool that returned a 5,000-row claims ledger, weighed the precedents in it, and moved on to the next claim. The ledger is now the main thing filling the context window. Since the bulk is a tool result and not earlier reasoning, clearing thinking blocks with `clear_thinking` misses the problem. The edit that fits is tool clearing, `clear_tool_uses`, from the beta context editing feature.